# Decision guide: how much capacity does a research group need from Claude?

This guide follows the options in Anthropic's Claude Team plan for scientists.

**Is the group at an academic or nonprofit research institution?** If so, it is in the population that the program serves: scientists at such institutions worldwide can get Claude at a discounted rate to start. Availability is limited and terms apply. The promotional price is not guaranteed, and the final price is confirmed after verification at sign-up.

**Does the group mainly need the tools and a shared workspace?** A Standard seat covers this. It costs $0 per month under promotional pricing, against a regular $20 per month, and one seat is the minimum. Each Standard seat brings Claude Science, Claude Code and Cowork, along with plugins for scientific databases and skills, shared projects and file creation, central billing and administration, and single sign-on (SSO).

**Do some members need more usage?** Premium seats, at a promotional $15 per month, add usage on top of the Standard features.

**Has a project outgrown the capacity that the group already has?** The next step is to apply for extra usage credits through the AI for Science program. AI for Science is Anthropic's grant program for ambitious research, and it funds months of sustained work by supplying extra usage credits. Anthropic reports that the program has backed hundreds of projects so far, across institutions and scientific domains. The credits come through an application and are separate from what a seat includes.